**Q: What does the default output of tax-season-organizer look like?**

It is a visual artifact, which in Anthropic's small-business plugin means an HTML page rendered in the house style. The tax-season-organizer skill specifies what goes on it. The page opens with the not-tax-advice line, "Prepared for review by your accountant — not tax advice." The deadline sits up top. The lead stat tile shows either the quarterly tax estimate or the count of 1099s, depending on which package was prepared. The page also carries the assumptions table, and missing W-9s appear as rows with a pill on each one.

That HTML page is the summary. The documents meant for the accountant keep the structure laid out in the skill's `reference/output-formats.md` file.